**An agent that gains a custom tool and computer use at the same step**

Consider a Claude Messages API agent that, at one step, should receive a freshly generated custom tool and also computer use. The two need different handling under the `inline-tools-2026-09-15` beta. The custom tool can travel as a full definition in the system message, as can other Anthropic-defined client or server tools. Computer use, like browser use, returns a 400 error when sent that way during the beta. Declare it in `tools` from the first request, with `defer_loading: true` to withhold it, and add it through a `tool_reference`; reserve `tool_definition` for the custom tool.